When an SDK bug breaks one of the ecosystem test projects of the Anthropic SDK for TypeScript, the breakage can be recorded so that the run does not fail: the broken step shows `XFAIL`. This tolerance does not extend to the install, whose failure fails the run as usual. After the step starts passing, `XPASS` appears and fails the run, prompting removal of the record. Ordering the broken step last lets the remaining steps execute. The record itself is the optional `knownFailure` field of `project.json`, holding the reason for the failure.